**Q: I assumed Rippling kept its decision-tree bot and just added a Claude agent alongside it. Is that how the Decagon deployment went?**

No, the agent was a replacement. Anthropic's case study on Decagon, the customer support platform that builds AI agents with Claude, says that Rippling replaced its automated decision-tree logic with a Claude-powered agent. Rippling, described there as a back-office platform for small businesses, is one of Decagon's customers. The agent guides Rippling's clients through complex HR and payroll processes while ensuring compliance with local regulations, according to the case study.